**A token-trimming lever that did not pay off in testing**

Trimming tokens is generally a way to spend less on Claude Platform at the same quality, but one such technique failed to save money when Anthropic measured it. A short run ended up costing more with it than without, while a long run showed no change. That technique is context editing, and these internal, directional results mean its savings should be verified rather than assumed.